**If the other Zoom App instance isn't open yet, is my `postMessage()` simply dropped? I suspect nothing gets buffered.**

Your suspicion is right. The Zoom Apps SDK keeps no queue for messages between a Zoom App's main client instance and its meeting instance. When one of the two isn't running, anything sent with `postMessage()` is lost. The zoom-apps-sdk skill in the Zoom plugin from Anthropic's knowledge-work-plugins repository gives this warning in its app communication example. In that example's settings pattern, the meeting instance sends its request from the `onConnect` listener, which fires once the other instance has connected.